# Worked Example: Personalizing a Free Claude Account

Marta tutors students and uses a free Claude account. She wants Claude to understand her work in general and also to handle two courses differently.

**Step 1: general guidance.** Marta starts with Instructions for Claude, the account-wide setting. It suits preferred methods, commonly used terms, typical scenarios and general communication instructions, so she covers each one:

> I prefer to teach from examples before rules. "Drill" means a short practice set. I often prepare lessons for one-on-one sessions. Keep explanations in everyday language.

**Step 2: one project per course.** Projects are available to every Claude user, free accounts included, although a free user can create five at most. Marta creates two, Algebra and Essay Writing, which leaves room for three more.

**Step 3: project instructions.** This feature is meant for project-specific context, workflow guidelines, task requirements and the role or perspective Claude should adopt. For Algebra she writes:

> Context: first-year algebra, currently on linear equations. Workflow: draft the problems first, then the answer key. Requirement: every drill has ten problems. Role: act as a patient teaching assistant.

Marta will open many chats about Algebra over the term. Project instructions are particularly useful in this situation: focused tasks, and context that has to stay consistent across multiple conversations in the same project.

**Step 4: combining features.** Instructions for Claude, project instructions and skills can each be used alone or together. Marta runs the first two side by side, and she can add a skill, which brings a specific behavior or capability to conversations, for formatting her feedback to students.